**Reference card: where Claude's on-demand compaction runs**

On-demand compaction lets an application ask Claude for a conversation summary at a time of its choosing and then carry on from that summary. It is enabled with the `compact-2026-09-04` beta. Support depends on both the model and the platform.

**Supported models, by family**

| Family | Model IDs |
|---|---|
| Fable | `claude-fable-5`, `claude-fable-5-1`, `claude-fable-5-2` |
| Mythos | `claude-mythos-preview`, `claude-mythos-5`, `claude-mythos-5-1`, `claude-mythos-5-2` |
| Opus | `claude-opus-4-6`, `claude-opus-4-7`, `claude-opus-4-8`, `claude-opus-5`, `claude-opus-5-5`, `claude-opus-5-6` |
| Sonnet | `claude-sonnet-4-6`, `claude-sonnet-5`, `claude-sonnet-5-5`, `claude-sonnet-5-6` |
| Haiku | `claude-haiku-5-5` |

The list totals eighteen models: three Fable, four Mythos, six Opus, four Sonnet and one Haiku. Within the Opus and Sonnet families, the lowest version numbers listed are `claude-opus-4-6` and `claude-sonnet-4-6`. The Mythos row includes the preview model.

**Platforms**

- Claude API
- Amazon Bedrock
- Claude Platform on AWS
- Claude Models on Google Cloud (Anthropic managed)
- Claude Models on Google Cloud (Google managed)
- Microsoft Foundry

Each of these platforms offers the feature in beta. None of them lists it at any other status, so a team that tracks its beta dependencies should record on-demand compaction as one wherever it deploys. Both Google Cloud offerings are covered, which means the choice between Anthropic managed and Google managed does not decide whether the feature is available.